Usage tiers set an account's rate limits on the Claude API, and there are three standard ones. Start gives entry-level limits, Build gives increased limits for growing applications, and Scale gives the highest standard limits, meant for production workloads. Model prices do not change between them: all standard tiers pay the published rates. Going beyond Scale's limits or getting custom pricing requires contacting Anthropic's sales team.